**Q: I want to sign off on everything my students send to a client or a court, with a record that I did. Which option in Anthropic's legal-clinic plugin does that?**

Choose the formal review queue, one of three supervision styles offered during the `/legal-clinic:cold-start-interview` setup. Under it, student output that is client-facing or court-bound goes into a queue. You review the item and approve or edit it, and then it is released. Every approval is logged, which gives you the record you want.

Picking this style turns on the plugin's `supervisor-review-queue` skill. The other two styles, configurable flags and lighter-touch, do not add the queue.